**Q: My loop over Compliance API projects stops as soon as a page comes back with fewer items than I asked for. That's the standard way to detect the last page, isn't it?**

Not for this endpoint. A page from `GET /v1/compliance/apps/projects` (List projects) can hold fewer projects than the `limit` parameter allows, or none at all, while `has_more` is still true. A short or empty `data` array therefore says nothing about whether you have reached the end, and your loop can exit early and miss projects.

Base the stopping condition on `has_more`, the boolean that reports whether more records exist beyond the current result set. While it is true, send another request with the response's `next_page` token as the `page` query parameter, even if the page you just received was empty.